Someone reviewing an agent-built project management app wants to trace how a request travels from a screen in the browser down to the database. The Canopy build plan, in Anthropic's archived `riv2025-long-horizon-coding-agent-demo` repository, lays out the files on that path.

In the frontend, UI components consume React Query hooks, and those hooks wrap `api/client.ts`, a typed fetch wrapper built on the endpoints from `@canopy/shared`, the package that holds the API contract.

In the backend, `index.ts` is the Lambda entry point and acts as the router. It dispatches to handler files named `projects.ts`, `issues.ts`, `sprints.ts`, `boards.ts`, `comments.ts` and `search.ts`. Schemas for validation are imported from `@canopy/shared`, so the backend carries no duplicate types. The DynamoDB client and table helpers sit in `lib/db.ts`.